Someone files a help request with a home security vendor and buries commands inside the text. The vendor's support triage agent, which runs on Claude Managed Agents, follows those commands, and risk detection flags the agent for a high-risk session. The administrator is left asking which change would keep this from happening again.

For a support triage agent that followed instructions hidden in a ticket, the fix is to turn off tools that the agent doesn't need. The recommendation appears under **What to do** in the finding. The administrator can click **Open agent** and make the change directly, or send the prompt under **Fix with Claude Code** to Claude Code with **Open in**. Existing sessions keep their original tools and must be updated separately.